**`onSharingSourceNotification`**

`onSharingSourceNotification` signals that screen sharing has started in Custom UI mode of the Zoom Meeting SDK for Windows. In response, the app makes three calls on the share render, the SDK child window for screen shares: it sets the share source ID, shows the window, and picks a view mode. The partner-built Zoom plugin in anthropics/knowledge-work-plugins gives `CSM_FULLFILL` and `CSM_LETTER_BOX` as the view mode options.

```cpp
pShareRender->SetShareSourceID(shareSourceID);
pShareRender->Show();
pShareRender->SetViewMode(CSM_FULLFILL); // or CSM_LETTER_BOX
```